Phase 6 of `earnings-preview-single`, the earnings preview skill in the S&P Global plugin, includes a cross-check step with four verifications. Claude confirms that every segment year-over-year figure has an actual prior-year row in `segments.csv`, marking it "y/y not available" if not. It confirms that stock return base dates are identical across tickers. It re-sums the components of multi-step calculations, for example matching LTM (last twelve months) EPS to its 4 quarterly values. It also confirms that quotes in `transcript-extracts.txt` are exact copy-pastes, not paraphrases.